# Fixed rules and conditional rules in the practice profile, compared

The AI Governance Practice Profile, written by the cold-start-interview skill of Anthropic's `ai-governance-legal` plugin (claude-for-legal repository), has seven sections: Company profile, Use case registry, Impact assessment house style, Vendor AI governance, AI policy commitments, Governance team and escalation, and Seed documents. Three of them can be compared by how they separate positions that depend on circumstances from positions that do not.

| Section | Depends on circumstances | Fixed |
|---|---|---|
| Use case registry | "Conditional" rows with conditions or requirements | "Never" entries with a reason; the "Red lines" list |
| Vendor AI governance | The company's standard and an acceptable fallback | The "Never" column; "The one thing" |
| Governance team and escalation | Five issues with a "when" trigger | Regulator inquiry: "Always" |

The registry is drawn from the interview and grows as new use cases arise. Its sample "Conditional" and "Never" rows are placeholders. Red lines are automatic nos "regardless of framing", each paired with a reason.

The vendor table applies its three columns to six terms: data use, auditability, liability for AI outputs, incident notification, human review rights and model change notification. "The one thing" stands apart from the table and names the vendor AI term that is an automatic no.

In the escalation matrix, a standard-tier use case moves up when its risk tier is ambiguous, and an elevated one when it falls outside approved categories. A high-tier case moves up for a new consequential AI product, biometric use or an automated adverse decision. Vendor AI incidents escalate on data exposure or model failure affecting customers, and employee AI misuse on a policy violation with legal exposure. The regulator row needs no trigger, and its escalation placeholder is "GC + you immediately".